**Software checks and human views: which one Claude Platform records**

Two different parties at Anthropic can touch the data in a Claude Platform workspace, and only one of them leaves a record for the customer.

The first party is software. Automated safety monitoring systems scan prompts and responses for misuse in every workspace that has Anthropic-managed storage or Enterprise Frontier Safeguards (EFS), the program that lets an organization bring its own storage and do its own review. Workspaces on Legacy Zero Data Retention (ZDR) are outside this monitoring. The scan involves no person, and it generates no `anthropic_access` event.

The second party is human. What the monitoring finds can be examined by approved reviewers who form a small, specialized Anthropic team, and no other team does this review. The step is called Anthropic Human Review, and it happens only while the setting is on. A new workspace on Anthropic-managed storage starts with it on. An EFS workspace always has it off, and there the organization's own team gets a Safety Case to review instead of Anthropic's team.

Access Transparency is the record of human access. Each time someone at Anthropic views the organization's data, one `anthropic_access` event is produced, provided that Access Transparency covers that access. Its reason codes describe the types of reasons for which Anthropic would access content.

Two limits shape how to read the record. The absence of events says nothing about whether automated monitoring ran, because monitoring never produces these events. Coverage is also partial: Access Transparency does not extend to every piece of data in an organization.